Noah starts a long refactoring job on a cloud workstation, then has to close his laptop and catch a train. He wonders whether the work stops, and what happens if Claude needs his approval for a command. He uses an SSH remote session in Claude Desktop on third-party (3P), version 1.40609.0 or later, where the Claude Code engine runs on the workstation and the interface stays on his laptop.

The engine can keep running on the host while Claude Desktop is disconnected. Permission prompts, however, appear in Claude Desktop, and the engine waits on the host until the user answers. A step that needs Noah's approval therefore waits for him. Where Claude Desktop passed an inference credential, the process on the host runs with it for as long as it runs, including while Claude Desktop is closed.